**Apply again** is the button for a second attempt after an Enterprise Frontier Safeguards (beta) application ends in **Not eligible yet**, the Verification Portal status for an application that Anthropic didn't approve or an approval that ended. Its use is tied to timing: when the page states when you can apply again, wait for that time and click it then. Some pages give no such time, and in that case the step to take is **Contact support**.